**MSCI Connector in the Claude marketplace**

The MSCI Connector is a listing in the Claude marketplace, found at claude.com/marketplace/plugins/msci. It carries the tagline "Data you can build on" and has an "Add to Claude" link for adding it to Claude. MSCI describes the connector as offering entitlement-based access to its proprietary data and analytics, and the page also names the tools that the connector provides.